**Q: Which package versions for the Claude + LangChain + Pinecone RAG notebook?**

The Claude Cookbook tutorial "Claude RAG agents with LangChain v1", published March 14, 2024, ran on Python 3.10.12 and pinned all nine packages in its install command:

```
%pip install -qU \
langchain==0.1.11 \
langchain-core==0.1.30 \
langchain-community==0.0.27 \
langchain-anthropic==0.1.4 \
langchainhub==0.1.15 \
anthropic==0.19.1 \
voyageai==0.2.1 \
pinecone-client==3.1.0 \
datasets==2.16.1
```

Five of the pins are LangChain packages. The other four are `anthropic` at 0.19.1, `voyageai` at 0.2.1, `pinecone-client` at 3.1.0 and `datasets` at 2.16.1. These are the versions that the March 2024 notebook was written against, so installing them gives you the same package set its author used.